Applying to the Anthropic verification program that matches an organization's use case is the way to request a verification-gated Mythos model. The Cyber Verification Program is among these programs. An organization that has not been verified through any of them cannot use Claude Mythos 5, whose availability is restricted to verified organizations.